**Q: anthropics/claude-code-playground, `claude-code/` directory: what's the layout?**

There are five subdirectories, each holding one kind of Claude Code setup:

- `hooks/` for hook examples
- `claude-md/` for real `CLAUDE.md` files with commentary
- `settings/` for `settings.json` examples
- `workflows/` for end-to-end personal setups that combine hooks, `CLAUDE.md` files and settings
- `mods/` for mods, meaning plugins that change what Claude Code does or draw their own UI

The directory's README is titled "Claude Code setups" and describes how people on the Anthropic DevRel team, which maintains the repository, actually configure Claude Code. It presents the entries in all five subdirectories as personal setups shared as-is rather than as recommendations.